`created_by`, `principal` and `scope` are nested objects in the example response of the Claude API's beta Update API Key endpoint, `POST /v1/organizations/api_keys/{api_key_id}`. There, `created_by` has an `id` and type `"user"`, `principal` has type `"user_actor"` and a `user_id`, and `scope` has type `"workspace"` and a `workspace_id`. The plain field `key_type` is `"user"`.

```json
"created_by": {"id": "user_01WxYzAbCdEfGhJkMnPqRsTu", "type": "user"},
"key_type": "user",
"principal": {"type": "user_actor", "user_id": "user_01WxYzAbCdEfGhJkMnPqRsTu"},
"scope": {"type": "workspace", "workspace_id": "wrkspc_01AbCdEfGhJkLmNpQrStUvWx"}
```